**Level two of progressive disclosure**

Level two of progressive disclosure is the point at which Claude loads an Agent Skill's full instructions. Progressive disclosure means that Claude takes in a Skill in stages. At the first level it has only metadata, the Skill's name and description. The second level begins once Claude decides that the Skill is relevant to the task. In a Messages API request to `claude-opus-5-6` that lists the `pptx` Skill and asks for a presentation, Claude loads the PowerPoint instructions and then runs the Skill's code to create the presentation.